# The retention sweep event in Claude Code telemetry

Claude Code periodically removes session transcripts and other application data that are older than the `cleanupPeriodDays` setting. This job is the retention cleanup sweep. From v2.1.227 onward, each run of it produces one OpenTelemetry (OTel) event named `claude_code.retention_sweep`, whose `event.name` attribute is `"retention_sweep"`. As with all Claude Code OTel events, the only destination is the telemetry backend that you configure.

## When the event appears

The sweep is a background job that runs no more than once in a session. Finding nothing to delete does not suppress the event. Two situations do leave a session without one:

- Any session on the same machine ran the sweep within the last 24 hours. Claude Code then holds the current session's sweep back by at least 10 minutes, and a session that ends before then sends nothing.
- The session was started as `claude -p` with `--bare`. Claude Code does not sweep in that mode.

## Whether the sweep ran

The `result` attribute has two values. `"complete"` means the sweep ran, and its counts are attached. `"skipped"` means Claude Code could not safely work out the retention period and paused the sweep. A skipped event has no counts, and it is the only kind that includes `skip_reason`.

## Which period applied

`period_days` gives the retention period, in days, at the start of the sweep. Claude Code takes `cleanupPeriodDays` from the merged settings and applies any change made by a `settings.read` hook. If the key is still unset, the period is `30` and `used_default` is `"true"`; in every other case `used_default` is `"false"`. A skipped event reports in `period_days` the value that would have been used, calculated from whichever settings sources were readable.